A `HeaderMismatch` error in the Model Context Protocol (MCP) Streamable HTTP transport, revision 2026-07-28, is the JSON-RPC error response that a server sends with HTTP `400 Bad Request` when header validation fails. Its `error` object holds the code `-32020` and a message. In this example, the `Mcp-Name` header said `foo` while the request body said `bar`:

```json
{
  "jsonrpc": "2.0",
  "id": 1,
  "error": {
    "code": -32020,
    "message": "Header mismatch: Mcp-Name header value 'foo' does not match body value 'bar'"
  }
}
```